**Moving one call out of the request handler**

A pharmacy-shelf planning app began as a tutorial script, and the whole script was pasted into a web handler. Each time a store manager asks for a layout, the handler defines the planner from scratch before running it.

That is a pitfall in Claude Managed Agents. Agents are persistent, so they are created once and then referenced by ID. The fix is to run `client.beta.agents.create` in setup code, store the ID it returns, and leave only session creation in the handler:

```python
def handle_layout_request(client, saved_agent_id, saved_environment_id):
    session = client.beta.sessions.create(
        agent=saved_agent_id,
        environment_id=saved_environment_id,
        async_tools={"type": "enabled"},
    )
    return session.id
```

Every later `sessions.create` call in this Python service receives the same stored agent ID. The recommended setup goes further and defines the agent in version-controlled files synced with `ant apply`.